"Let me fix that for you," reads the reply in a number-puzzle game's admin panel, yet `primes.py` on the server is unchanged. The developer had given `claude-opus-5-6` the text editor tool through the Claude Messages API and expected the file to be rewritten.

The text editor tool runs in the developer's own environment, so Claude only asks for the change. The response arrives with `stop_reason: "tool_use"` and holds a `tool_use` block, which is Claude's request to run a tool. The block is named `str_replace_based_edit_tool`:

```json
{
  "type": "tool_use",
  "id": "toolu_01PqRsTuVwXyZAbCdEfGh",
  "name": "str_replace_based_edit_tool",
  "input": {
    "command": "str_replace",
    "path": "primes.py",
    "old_str": "    for num in range(2, limit + 1)",
    "new_str": "    for num in range(2, limit + 1):"
  }
}
```

The game's backend has to open `primes.py`, swap `old_str` for `new_str`, save the file, and report the result to Claude.